"Graduation" is the rule in `lessons.md`, the incident log of Anthropic's On-Call Kit, for moving lessons out of the log. It applies when a tag accumulates 3 entries with the same mechanism, or when an entry stops being a story and becomes a procedure, meaning a checklist someone could follow cold. The material is promoted into that failure class's reference file by PR (pull request), under rule 9 of the kit's CLAUDE.md, and the entries are replaced with one pointer line. The promotion is itself recorded as an entry, and the reference file's provenance points back to the log.